# Draft Review: Four Claims That Overstate the AI Fluency Index

These comments review a draft that cites Anthropic's AI Fluency Index (February 2026), a study of collaboration behaviors in Claude.ai conversations.

**Draft:** "The Index shows how the average person uses AI."
**Comment:** The sample includes only Claude.ai users who held multi-turn conversations during one week in January 2026. Those users likely skew towards early adopters who are already comfortable with AI. Call it a baseline for that population, not a universal benchmark. One week of data cannot show seasonal or longitudinal effects, and other AI platforms are absent.

**Draft:** "It measures whether people use AI output responsibly."
**Comment:** Remove this. The 4D AI Fluency Framework behind the study defines 24 behavioral indicators, and only the 11 that are directly observable in Claude.ai conversations were assessed. Every behavior tied to responsible and ethical use of AI outputs takes place outside those conversations and was not captured.

**Draft:** "Iterating makes users more critical of Claude's answers."
**Comment:** Change "makes" to language of association. The findings are correlational. Anthropic does not know whether one behavior causes another or whether both reflect a common factor, such as task complexity or user preferences.

**Draft:** "The same results are confirmed for Claude Code."
**Comment:** "Confirmed" is too strong. An initial analysis found consistency between Claude Code conversations and Claude.ai conversations, but Anthropic described it as preliminary. Claude Code is used mostly by software developers, and its very different user base and functionality mean that more substantial research is necessary.